**Do I need the Asana plugin if I already have the connector?**

*New to Claude Tag here. I see both an Asana "connector" and an Asana "plugin" mentioned. Aren't they the same thing?*

They do different jobs, and you should use them together. In Claude Tag, the Asana connector supplies the access: Claude's personal access token and the allowed website `app.asana.com`. The Asana plugin, which comes from Anthropic's plugin marketplace, supplies the know-how, so that Claude understands how to call Asana's HTTP API. The connect form may offer to include the plugin for you; if it doesn't, add it on the Claude Tag Skills and plugins tab.